`BetaManagedAgentsDeletedSession` is the object that the Claude API returns from Delete Session, the beta endpoint at `DELETE /v1/sessions/{session_id}`. It serves as confirmation that a Managed Agents session has been permanently deleted. The object has three fields. `type` is always `"session_deleted"`, `session_id` is a string holding the ID of the deleted session, and `id` is a string that is deprecated in favor of `session_id`.